Inference inputs and outputs are not retained by Anthropic when Claude is called on Amazon Bedrock, where AWS processes the data and Anthropic's Zero Data Retention program has no role. After a migration to Claude Platform on AWS, Anthropic becomes an independent data processor for that inference data. Choosing one platform over the other does not remove a model-specific rule: the data retention requirement for Covered Models holds on Bedrock and on Claude Platform on AWS alike.